`office_agent.user_prompt`, `office_agent.api_request`, `office_agent.api_error`, and `office_agent.tool_result` are log records that Claude for M365 add-ins send to an OpenTelemetry collector delivered by an administrator-managed settings document. They cover, in order: each prompt when its turn ends; each model call that completes; each model call that is refused, fails, is cut off, or that the user stops; and each tool call recorded as an `agent.tool_execution` span, whether or not traces are on. All four carry `event.name`, `duration_ms`, and the attributes of the span they report, minus tool output and reply text.